A laboratory director is asked to review a protocol that says only "blood will be drawn and tested." Two labs are involved, and she cannot tell what her lab must run or how much sample will arrive.

Section 8.1, Efficacy Assessments, of the FDA clinical protocol template in the clinical-trial-protocol skill (anthropics/healthcare GitHub repository) asks for exactly that detail. For laboratory evaluations, the protocol includes specific test components; for research laboratory assays, it names the specific assays. In both cases it gives the estimated volume and type of specimen needed for each test. When more than one laboratory is used, it specifies which evaluations or assays each laboratory performs.

Special instructions for preparing, handling, storing and shipping specimens are explained briefly in Section 8.1, with the detailed discussion placed in the study's MOP, a separate document of procedures. She sends the draft back with those requests.